Consider a customer who requests a refund, asks where a second order is and wants product information, all in one message. Which concern is primary? Without guidance, Claude might struggle to decide. A developer maintaining a ticket router, such as the `claude-haiku-5-5` classifier in Anthropic's example, can clarify the prioritization of intents in the prompt, so that Claude can rank what it extracts and identify the main concern. The edge case being solved is issue prioritization confusion caused by multiple issues.